**404 responses from Get Review Case (Claude API, beta)**

Get Review Case, the Claude API's beta endpoint `GET /v1/compliance/review/cases/{case_id}` for reading one compliance review case, returns the same 404 in three situations: the case doesn't exist, the API key can't reach the case, or Anthropic hasn't sent the case. A review case is a record of messages that Anthropic flagged and sent to an organization to review. Because the response is identical, the 404 doesn't reveal which of the three situations applies.